**`anthropic-beta` on organization webhook requests**

The `anthropic-beta` header must accompany every Admin API request under `/v1/organizations/webhooks`, the path for managing organization webhook endpoints on the Claude API. The feature is in beta, and the header looks like this:

```
anthropic-beta: webhooks-2026-10-07
```

The rule covers listing, creating, getting, updating, and deleting endpoints, and replacing a signing secret. If you work through the SDK or the CLI, it adds the header for you.